To prevent grade inflation and keep interviewers from scoring on gut feeling alone, Anthropic's small-business plugin advises giving them a shared frame of reference. The method is to define, competency by competency, the behavior that earns a 1, a 3 and a 5 on the five-point scale. The job-post-builder skill's interview guide reference calls these written definitions the 1/3/5 behavioral anchors and places them in the Scoring Rubric.